Mei is reviewing a colleague's Terraform change for a tutoring service. The colleague tested one particular way of handling long conversations as though its name were a plain true-or-false value, and Mei suspects that something is missing from the end of the expression.

She is right. In the `anthropic_models` data source of the Anthropic Terraform provider, each context management strategy is a nested object and not a Boolean. The three strategies under `items.capabilities.context_management` are `clear_thinking_20251015`, `clear_tool_uses_20250919` and `compact_20260112`, and every one has its own read-only `supported` Boolean one level further down.

The colleague's path stopped at `compact_20260112`. The true-or-false answer is at:

```text
items.capabilities.context_management.compact_20260112.supported
```

The other two strategies follow the same pattern:

```text
items.capabilities.context_management.clear_thinking_20251015.supported
items.capabilities.context_management.clear_tool_uses_20250919.supported
```

These are separate attributes from `items.capabilities.context_management.supported`, the Boolean on the parent object.